`/build-dashboard`, a skill of Anthropic's Data Analyst plugin (`data`), generates a single HTML file with a semantic HTML5 layout and a responsive grid built with CSS Grid or Flexbox. The file contains filter controls (dropdowns, date pickers, toggles), KPI cards, chart containers and a data table with sortable headers. Its styling is card-based with subtle shadows, uses clean whites and grays with accent colors for data, relies on system fonts for fast loading, and includes print-friendly styles.